**Can I return `status: "running"` for a slow bash tool command? The API says "only when the call's tool is a custom tool that the request defines."**

No. On the Claude Messages API, only calls to custom tools can be async. The bash tool and the wait tool aren't custom tools, so a running result for one of their calls, or a late result that follows an earlier result, triggers that 400 error.

Treat the bash call like any ordinary tool call: let the command finish, then send its result once. If `messages` already contain a running result or several results for that call, replace all of them with a single final result.